**I can create and delete ClaudeTag Slack channels in Go, so I tried `SlackWorkspaces.New` and it won't compile. Aren't the two services symmetrical?**

They aren't. In the Anthropic Go SDK, the beta service `client.Beta.Organization.ClaudeTag.SlackWorkspaces` has only `Get`, `Update` and `List`. Unlike `SlackChannels`, it defines no `New` and no `Delete`. For a single workspace you can read it or update it by ID:

```go
var getParams anthropic.BetaOrganizationClaudeTagSlackWorkspaceGetParams
ws, err := client.Beta.Organization.ClaudeTag.SlackWorkspaces.Get(ctx, id, getParams)

var updateParams anthropic.BetaOrganizationClaudeTagSlackWorkspaceUpdateParams
updated, err := client.Beta.Organization.ClaudeTag.SlackWorkspaces.Update(ctx, id, updateParams)
```

`Get` sends GET and `Update` sends POST to /v1/organizations/claude_tag/slack_workspaces/{id}. Both return `*anthropic.BetaClaudeTagSlackWorkspace` and an `error`.